Having several accounts on one server is the typical reason an MCP server's authorization server requires an account identifier, such as `acme-prod`. In Claude Managed Agents, workload authorization grants (the by-request Claude API beta that lets an agent call a server as itself) provide a field for that value on the `wag` credential. It is optional and is set when the server requires one. Its name is `aud_tenant`, spelled `audTenant` in the Java and PHP SDKs and `AudTenant` in C# and Go.